# How to take stock of what Claude for Outlook has stored on a device

Claude for Outlook is part of Claude for M365, which keeps its data in IndexedDB databases in the browser storage that Office provides. Anthropic does not back this data up, so it helps to know what exists before a device is rebuilt. Consider the databases in this order.

1. **Start with `claude-chat-history`.** In Outlook, every file a user attaches to the chat is stored in full, whatever its type. The same all-files rule applies in a third-party platform deployment or while code execution is off; images, PDFs, `.pptx`, and `.potx` attachments are kept in full in any case. Also count other files Claude downloaded to work with, files of the skills a conversation used, files returned by connectors, and data Claude saved while working. These can include document content and email and calendar data from Microsoft Graph.

2. **Allow for `claude-chat-history-second`.** On a device where the browser couldn't create the first database, the add-in uses this one, with the same contents and scope. Do not assume only one of them is in use, because both can then hold conversations.

3. **Include `claude-mail-style`.** Only Claude for Outlook uses it. It contains the learned writing style, draft preferences, and scratchpad for one user.

4. **Check whether `claude-memory` applies.** It is used only when the user signed in with a Claude account and memory is on. It is scoped to one user and holds notes Claude saves for use in later conversations, for example the user's role, feedback on Claude's work, or project details. Every note has a file name, its text, the user's ID, and the time of its last change, and a note can include content from a document Claude read.